**Firmware Update Rules (Zoom Phone API)**

Firmware Update Rules is a six-operation tag of the Zoom Phone API, per the endpoint inventory in the partner-built Zoom plugin for Claude. Five operations list, add, get, update and delete rules, the last three by `ruleId`. The sixth sits on a different path, `/phone/firmwares`, and lists updatable firmwares rather than rules.

```
GET    /phone/firmware_update_rules           ListFirmwareRules
POST   /phone/firmware_update_rules           AddFirmwareRule
GET    /phone/firmware_update_rules/{ruleId}  GetFirmwareRuleDetail
PATCH  /phone/firmware_update_rules/{ruleId}  UpdateFirmwareRule
DELETE /phone/firmware_update_rules/{ruleId}  DeleteFirmwareUpdateRule
GET    /phone/firmwares                       ListFirmwares
```